Adobe and HubSpot were among the tools with interactive connectors in Claude when Anthropic announced embedded apps on November 10, 2026. Adobe's connector lets users ask Claude to retouch, edit and add effects to photos, and to highlight, edit and redact PDFs. HubSpot's lets users prioritize pipeline tasks and follow-ups, then act on them in Claude.